**Q: Our vendor's DPA says we can read their third-party audit reports but never audit them ourselves. I've been negotiating these for years and it bothers me. Where does Anthropic's legal plugin come down?**

The plugin's compliance-check skill treats that as an issue. Its checklist for a Data Processing Agreement (DPA) verifies that the controller has the right to conduct audits and inspections, or to accept third-party audit reports. Its table of common DPA issues then flags agreements with no audit rights, or with audit rights only via third-party reports. The risk it gives is that the controller cannot verify compliance.

The skill's standard position combines the two approaches: accept SOC 2 Type II, plus a right to audit upon cause. The skill does not provide legal advice, and it says qualified legal professionals should review its assessments.